`UserProfileAction` is a type in the Action URLs part of the Claude API's user profiles. An Action URL is a link that sends a profile's end customer to the Verification Portal, and `UserProfileAction` describes the action that the person who opens that URL takes. It is discriminated by `type`, meaning that the value of the `type` field tells which kind of action it is. Its definition is:

```
UserProfileAction = UserProfileEnrollEndUserAction
```